**Questions and answers on relying on and sharing a privacy triage result**

These answers concern the use-case-triage skill in the privacy-legal plugin of Anthropic's anthropics/claude-for-legal repository, which classifies data processing activities.

**What does a STOP result mean?**
STOP is given when the activity conflicts with the privacy policy or, as described, has no lawful basis. The activity must be redesigned before it proceeds.

**Does a classification hold in every jurisdiction?**
It may not. Triage works within the jurisdictional scope set in the user's configuration, and the skill warns that lawful bases, assessment triggers and privacy rules vary materially by jurisdiction, contrasting GDPR, state consumer privacy laws and sectoral law. If the controller, the data subjects or the activity itself falls under a different jurisdiction, the classification might not apply as written.

**Why might a user be asked who will receive the result?**
The skill has Claude perform a destination check before producing output. When a channel, distribution list, counterparty or "everyone" has been named, the question is whether that audience is inside the privilege circle, the group within which legal protection is kept. The skill states that vendors, public channels, company-wide lists, and counterparty or opposing counsel waive the protection, as do clients where work product is concerned.

**What happens if the audience appears to be outside that circle?**
The instruction is to flag it and let the user pick among three options: a privileged version that goes to legal only, a sanitized version suited to the broader channel, or both versions. Quietly applying a privileged header and then helping to paste the text where the header gives no protection is ruled out.